Because OneDrive for Business keeps files in a SharePoint library, Claude's Microsoft 365 connector uses one set of write tools for both, and they work in OneDrive wherever the user already has edit access. Creating a new file is `sharepoint_upload_file`, replacing a file's content is `sharepoint_update_file`, and adding a folder is `sharepoint_create_folder`. Renaming, moving, copying, and deleting a file or folder are `sharepoint_rename_item`, `sharepoint_move_item`, `sharepoint_copy_item`, and `sharepoint_delete_item`. For work or school accounts with write tools enabled, the permission for the whole set is `Files.ReadWrite.All`.